`CacheCreationInputTokens` and `CacheReadInputTokens` are two fields under `Usage` on a message response in the Anthropic Go SDK. They are the values to read when verifying prompt cache hits on the Claude API after a request has set `CacheControl`, the field that marks content for caching.

```go
resp, err := client.Messages.New(context.Background(), params)
if err != nil {
    log.Fatal(err)
}
fmt.Println(resp.Usage.CacheCreationInputTokens)
fmt.Println(resp.Usage.CacheReadInputTokens)
```